eval-audit-and-sweep, a workshop skill in Anthropic's anthropics/cwc-workshops repository, has Claude check which models the user has API access to before a sweep. If fewer than two models survive that access check, the skill tells Claude to say so before launching. The warning matters because the result will then only rank parameter settings within one model and will not answer "which model."